**I've edited property videos for years. Am I right that the skill inside Just Listed outputs MP4 and handles motion on still photos?**

You're right on both counts. The Just Listed plugin for Claude includes a skill named `listing-video`, and it produces a real estate listing video as an MP4. Its inputs are photos and video clips. For motion, it applies smooth Ken Burns camera moves, meaning slow pans and zooms across a still image, and it adds transitions. The skill also puts in music and a title. For narration, `listing-video` creates the voiceover from either the user's own recording or a script that the user pastes in.